An upgrade rollback in self-hosted Claude Managed Agents calls for a database restore when the old release refuses the migrated database. The restore has two parts: the backup takes over as the deployment's database, and the release that the backup came from is started. Clients lose everything that they've written since the backup started, because the restore discards it.